**Why GitHub files in a Cowork project fall behind**

Files added to a Cowork project from GitHub are copies, so later changes in the repository don't reach them automatically. This applies where an organization deploys Claude Desktop with its own model provider and has set up the GitHub connector. Local edits survive an update: a copy that you or Claude modified is kept as a file of its own, and the repository's version arrives beside it. The control that pulls in the latest version is **Sync now**, which projects lack when the organization has the project coordinator turned on.